**A standby deployment that copies the primary's settings**

A ferry operator's timetable bot runs on Claude Models on Google Cloud (Anthropic managed) and asks a remote tool server for sailing times. The team is adding a standby on Claude Platform on AWS and plans to duplicate the configuration file, which sets the beta header `mcp-client-2026-09-15`.

That line needs changing. The header switches on the MCP connector, the beta Messages API feature for calling remote Model Context Protocol (MCP) servers, and the listed values differ by platform:

| Platform | Listed headers |
| --- | --- |
| Claude API, Claude Models on Google Cloud (Anthropic managed) | `mcp-client-2026-11-21`, `mcp-client-2026-09-15`, `mcp-client-2025-11-20` |
| Claude Platform on AWS, Microsoft Foundry | `mcp-client-2026-11-21`, `mcp-client-2025-11-20` |

The AWS standby should send `mcp-client-2026-11-21` or `mcp-client-2025-11-20`. A standby on Microsoft Foundry would face the same choice between those two values.